**How to see whom a member-owned Plugin has been shared with**

The List Plugin Shares endpoint of the Claude Platform's beta organization API reports the shares that the owner of a member-owned Plugin has given. These steps use it.

1. Identify the Plugin. The endpoint takes the Plugin's identifier in its path as `plugin_id`. Shares have no ID of their own, so there is no share identifier to look up first.

2. Send a GET request to the endpoint, replacing `{plugin_id}` with the Plugin's identifier:

```
GET /v1/organizations/plugins/{plugin_id}/shares
```

3. Read the list from the top. Shares are listed most recently granted first, so the opening entry is the latest share the owner gave and older grants follow it.

4. Keep the three possible audiences in mind while reading. The listing covers shares given to every member of the organization, shares given to an RBAC Group, and shares given to one member.

5. Treat the result as a report. Shares are read-only in this API, so the listing shows what the owner has granted, and this API offers no way to alter those grants.

As an example, suppose an owner first shared a Plugin with one colleague and later shared it with every member of the organization. Because the newest grant comes first, the organization-wide share would appear ahead of the share given to the colleague.